A Claude Code user who wants to add, set up or sign in to Timebase Atlas, a knowledge graph for industrial data, needs a connection to a Timebase Atlas MCP server. Making that connection, and repairing one that has stopped working or is otherwise not working, is handled by the component named connect in the Timebase Atlas plugin on the Claude marketplace.